Four gaps separate the Claude Agent SDK's Simple Chat App demo (`simple-chatapp` in anthropics/claude-agent-sdk-demos) from production use. The agent can use tools like Bash, file system operations and web requests, which calls for isolating the SDK in its own container or service. Chats vanish on restart, which a database for persistent storage addresses. Agent Sessions depend on the SDK's internal conversation state, so they need transcript syncing to outlast a restart. Anyone can access any chat until user authentication and authorization are added.